**Q: Logging in through the browser is the most recent thing I did, so `ant` should prefer that over an API key I exported months ago, right?**

Recency doesn't decide it. Anthropic's `ant` CLI checks `ANTHROPIC_API_KEY` and `ANTHROPIC_AUTH_TOKEN` ahead of login profiles, and a stale export of either is the number one auth trap.

- Before `ant` 2.17.0, either variable overrides every profile.
- From 2.17.0, either variable overrides every profile except one passed with `--profile`. The active profile and a profile named in `ANTHROPIC_PROFILE` still lose.

On 2.17.0 or later, `ant --profile <name> models list` therefore runs under your login. On any version, unsetting the variables lets the profile be used. Setting one to an empty string doesn't help: `ANTHROPIC_API_KEY=""` still wins and authenticates with an empty key.